**Finding the organization ID for an Anthropic Terraform example**

The examples for the Anthropic Terraform provider, apart from `bedrock`, take an organization ID through the environment variable `TF_VAR_organization_id`. It is set in the shell ahead of `terraform init` and `terraform apply`, with the placeholder replaced by the real value:

```bash
export TF_VAR_organization_id="<organization ID>"
```

A user who does not know the value can display it with this command:

```bash
ant auth status
```